**"It's a recent model, so it must take system messages mid-chat"**

*A developer making an assumption:* We run Claude Sonnet 5 on Amazon Bedrock's `bedrock-runtime` endpoint with InvokeModel. I plan to drop a system message into the conversation whenever a support ticket changes priority. That works, right?

**Answer:** Not with that model. Mid-conversation system messages, meaning system instructions placed partway through a conversation, are not available on Claude Sonnet 5. On `bedrock-runtime` the feature is offered through the InvokeModel API on select models only, so being on InvokeModel covers just half of what you need.

You have two ways forward. Keep Claude Sonnet 5 and put the priority instructions in the top-level `system` field, or migrate to a model that supports mid-conversation system messages on `bedrock-runtime`.